**Q: Sandboxed command failed in Claude Code. Where do I see the actual error?**

Press `Ctrl+O`. That shortcut opens Claude Code's transcript viewer, where you can read the error from the failed command.

The exact wording matters when Bash sandboxing is on, because the sandbox limits both where Claude's shell commands can write and which hosts they can reach, and different messages call for different fixes. `Connection blocked by network allowlist` means that you should allow the host by adding it to `sandbox.network.allowedDomains`. `could not lock config file .git/config` means that the command has to be run outside Claude Code. Read the message in the transcript viewer first, then pick the fix that matches it.